A meal delivery service wants the path from Claude to its menu tools to survive the loss of a Kubernetes cluster. A second cluster is ready, and the developer needs the order of work.

In Claude Enterprise, this means adding another install of the tunnel stack to the existing MCP (Model Context Protocol) tunnel with the Helm chart. After reading the best practices for several installs, the developer takes three steps:

1. Meet the Helm prerequisites, including the new cluster's IP allowlist entry and outbound connections.
2. Choose `gateway.replicaCount` (2 by default) for each cluster so that all installs total at most three tunnel clients, one per pod or host. Apply the change in every existing cluster whose count changes.
3. From a new directory, follow the whole Helm setup with that count. Steps that differ for another install of an existing tunnel are marked.